**Q: When I click allow on a shell command, what precisely have I approved? Asking because the command uses a relative path and an environment variable. This is Claude Managed Agents with async tools.**

**A:** You approved the call's input and nothing more. In Managed Agents with async tools (beta, header `managed-agents-2026-04-01`), a confirmation doesn't cover the files or the shell state that the call reads. The agent's scripts can make other calls while yours waits, and those calls can change files, the shell's working directory, and its environment variables. Your relative path could resolve somewhere else by the time the command starts, and the variable could hold a different value, even though the command text is exactly what you reviewed.